Connecting team members with the right lawyer at Anthropic was the purpose of a custom tool that came from a department without traditional development resources behind it. The Legal team built it in prototype form as "phone tree" systems. Anthropic cited the example in its July 24, 2025 article about how its teams used Claude Code, the company's agentic coding tool.